**Briefing: the Claude Tag API beta**

**What was announced.** On October 23, 2026, Anthropic announced the Claude Tag API, a way to manage Claude Tag's Slack settings from code. The release is a beta for Claude Enterprise. Its changelog entry lists Slack as the surface, IT and admins as the department, and Enterprise as the account type.

**What it does.** Claude Tag has settings that apply to Slack channels and to Slack workspaces. The API adds endpoints through which an organization can read those settings and change them, working from its own systems.

**What Anthropic says it is for.** Anthropic names three uses:

1. An approval workflow can turn Claude on channel by channel.
2. The organization's Claude Tag configuration can be kept in version control.
3. An audit can cover what applies in every Slack channel, including where each setting comes from.

The first use involves changing settings, since it switches Claude on in a channel. The third involves reading them, and it reports the origin of each setting as well as the setting itself.

**Who can use it.** Access depends on the type of organization. Claude Enterprise organizations can use the endpoints while they are in beta. At the time of the October 23, 2026 announcement, the Claude Tag API was not available to Claude Console organizations.